An IT lead at a staffing agency reviews every add-on before the sales team installs it. For a Salesforce pipeline review plugin, he wants an inventory of its parts and, in particular, anything that runs on its own at a set moment.

The "What's included" list for Sales Analytics Agent on the Claude marketplace shows the `salesforce-ask` skill, which guides pipeline reviews, and three more entries. `PostToolUse` is described as running after a tool call. `SessionEnd` is described as running when a session ends. The third entry is `UserPromptExpansion`. For his inventory, he records two components tied to stated moments, after each tool call and at the close of a session, plus `UserPromptExpansion` and the skill.